`brk-multihub://pivot.claude.ai` is the redirect URI that Microsoft sign-in for the Claude for Microsoft 365 add-in needs. An admin adds it on a Single-page application platform in the Entra app registration. It carries a risk: another Claude organization that a member authorizes can request the member's tokens from any of the admin's Entra apps that has this URI, and send them to its own address. That covers ID tokens, and access tokens for Azure AI or other APIs that the app has consent for. Tenant restrictions limit this only for traffic through the organization's proxy.